**Replacing what the user typed before it is sent**

When a Claude Code mod replaces a prompt typed as plain text, the replacement is what appears afterward in the transcript and in the prompt history. The original wording is in the event's `text` field, `e.text`, and the hook hands the next handler a copy with that field changed:

```javascript
return next({ ...e, text: newText })
```

That return value goes in a JavaScript hook registered for `prompt.submit`.